Leaving a payment processor out of a close packet without mention is worse than leaving it out and saying so, according to Anthropic's guidance for Claude on month-end closes. The disclosure goes in the packet's "Not available" line, which the guidance says protects the owner of the business. This position is stated in month-end-prep, a skill shipped with the Small Business plugin.